**I expected memory versions to hang off the memory itself, with `memory_id` in the URL. Is that where the Claude API beta puts them?**

No. In the Claude API beta reference, the memory version paths sit under the memory store, not under an individual memory, and `memory_id` doesn't appear in them:

```
GET /anthropic/v1/memory_stores/{memory_store_id}/memory_versions
GET /anthropic/v1/memory_stores/{memory_store_id}/memory_versions/{memory_version_id}
```

The first call is List Memory Versions, and its path needs only the store's identifier. The second is Retrieve a Memory Version, which adds `memory_version_id` to pick out one version. The segment after the store's identifier is `memory_versions`, alongside the store's `memories` segment rather than inside it.